**Cleared metadata leaves no field in a Managed Agents update event**

Clearing a session's metadata to empty and leaving it untouched look the same in the update event of Managed Agents (beta, Claude API): both omit the field. A client therefore cannot conclude from its absence that the metadata stayed as it was. When an UpdateSession request sets non-empty metadata, the event includes every key the session holds afterward, not just the edited ones. The field is `metadata`, on events of type `session.updated`.